# How to set up the Python SDK for Claude Managed Agents on Amazon Bedrock

These steps prepare a Python program to call Claude Managed Agents, which is in beta on Amazon Bedrock. They assume that your AWS account, IAM roles and sandbox are already set up according to AWS's guide to Claude Managed Agents.

**1. Install or upgrade the SDK.** The packages that you install for Claude in Amazon Bedrock also contain the client for Claude Managed Agents. Install the latest version, or upgrade with your package manager if the SDK is already present. A project that doesn't use an SDK can call the REST API, and AWS's guide links to its reference.

**2. Prepare the environment.** Three conditions need to hold:

- The credentials that sign requests belong to an IAM role.
- `AWS_REGION` names a region where Claude Managed Agents is available.
- `AWS_BEARER_TOKEN_BEDROCK` is unset, so that the client signs requests with your AWS credentials.

**3. Create the client.**

```python
from anthropic import AnthropicBedrock

client = AnthropicBedrock()
```

The constructor needs no arguments here, because the client looks up credentials through the default AWS credential chain. Its Claude Managed Agents requests go to `https://bedrock.{region}.amazonaws.com/anthropic`.

**4. Find the resources.** The SDK supports three Claude Managed Agents resources on Amazon Bedrock. In Python they are:

- `client.beta.agents` for agents
- `client.beta.sessions` for sessions
- `client.beta.memory_stores` for memory stores

TypeScript spells the last one `client.beta.memoryStores`. When another Claude Managed Agents guide shows a different name for one of these resources, use the name listed here.